**Worked example: running a class board with the Padlet connector for Claude**

Padlet is a platform for collaborative visual boards called padlets, and its connector lets a user work with those boards in conversation with Claude. This illustrative example follows a teacher who collects a class assignment on one padlet.

1. **Opening the board to the class.** The teacher asks Claude to set up sharing. The connector manages sharing settings by modifying permissions, passwords, collaborators, and email invitations.

2. **Setting the deadline.** The teacher wants the board frozen when the assignment is due. The connector can schedule automations such as timed freezes, and `create_automation` is among its tools. It can also freeze or unfreeze a board on demand, and its tools include `freeze_padlet`.

3. **Reviewing the work.** Students have posted a mix of photos, recordings, and files. The teacher asks Claude for a summary. Reading, searching, and summarizing board content are all supported, including AI analysis of images, videos, audio, and document attachments. The tool list includes `analyze_post_attachments`.

4. **Giving feedback.** The teacher has Claude leave remarks on several posts, since the connector lets users comment on posts and moderate discussion.

5. **Recording grades.** Finally, the teacher grades the student submissions through the connector. Grades can be synced via LTI to a connected learning management system (LMS), for example Canvas or Schoology.